Alerts is one of the capabilities of the Sumo Logic plugin for Claude, which connects Claude to a Sumo Logic environment. It searches for and retrieves alerts by three criteria: status, severity and monitor name. Two tools provide it, `alerts___alertsSearch` for searching alerts and `alerts___alertsReadById` for reading an alert by its ID.